**`list-keys` and `revoke-key` in `cma-server-admin`**

`list-keys` and `revoke-key` are the `cma-server-admin` subcommands for retiring an environment key in self-hosted Claude Managed Agents. `list-keys` shows the old key's ID and takes the same `-base-url`, `-env`, and `-key-file` flags as `mint-key`, the subcommand that creates keys. `revoke-key` revokes the key whose ID is passed to `-key-id`:

```bash
echo "$ANTHROPIC_API_KEY" | ./cma-server-admin revoke-key \
  -base-url http://127.0.0.1:8400 -env env_01595EKxaaTTGwwY3kyXdtbs \
  -key-id etok_01AbCdEfGhIjKlMnOpQrStUv -key-file -
```

`ANTHROPIC_API_KEY` holds the server API key. Revoke only when no worker uses the old key anymore.